**Why a customer can't be billed until a new code is exchanged**

Suppose an app on Claude Platform OAuth (beta) uses Linked billing, and new requests billed to one customer have stopped even though that customer has just approved the app again. If the customer was unlinked earlier, this is expected. Approval alone doesn't restore billing, because the app must also exchange the new approval's code. The gap between those two points is the effect of an unlink, which ends the connection between the customer's Claude organization and their user profile.